**A Bundle can remember an older name than the one a read shows**

Reads of a Claude Tag Bundle's repositories show GitHub's current names, but the Bundle itself keeps the name from the last change to each list. That older value helps decide when the beta, Enterprise-only Claude Tag API accepts an outdated entry. It stays the same after a request that changes nothing. It also survives removal-only requests in organizations that store data outside the US, and in those that use, might use, or couldn't be checked for a customer-managed encryption key (CMEK). This remembered value is the repository's stored name.